After a busy season, Jorge, an independent electrician, has three months of unsorted transactions in QuickBooks. He is also tired of labeling the same supplier's charge every month.

The Intuit QuickBooks in Claude plugin (United States, web and desktop) handles both problems. For the backlog, Claude can categorize the transactions, match them to invoices and bills, and reconcile his accounts against his bank statements. A request such as "Catch me up on my books for November" gets it started. For the repeating charge, Jorge can set a vendor rule by telling Claude how that vendor should be categorized, in the style of "My web hosting bill is always software."

One warning applies to rules. If Jorge approves a rule that adds transactions automatically, future matches are added without Claude asking him, so he should read such a rule carefully before approving it.